Installers using a solar-quote web app see an empty chat pane while the agent checks roof data, tariffs and panel stock through many tool calls. The developer is ready to rewrite the prompt. Her front end displays only `text` blocks.

The first check belongs in the client. On Claude Fable 5.2, the notes the model writes between tool calls come back as progress-update `thinking` blocks, which say what it found and what it is doing next. At the default `thinking.display` value of `"omitted"`, their text is empty, so an interface that renders only `text` blocks can look silent throughout a long agentic turn.

She should set `display` to `"updates"` (beta, with the `thinking-display-updates-2026-08-18` header) or to `"summarized"`, and then render the `thinking` blocks between tool calls that contain text.